Who gets access, how spending is managed, and how to see activity across teams: Anthropic identified these on April 9, 2026 as questions that arose when early enterprise adopters tried to extend a one-team success to the wider company. In Anthropic's view, admin teams need governance and visibility when agents with such capabilities are deployed organization-wide. The agent product these adopters wanted to expand was Claude Cowork.